At a logistics company on a Claude Enterprise plan, requests to link Claude with Outlook and Teams are piling up while both Owners are travelling. Priya, who handles internal tools, has been forwarding the requests and waiting, assuming nobody else is allowed to act.

She may already be able to do it. On Enterprise plans, a member whose custom role sets **Libraries** to **Can manage** can add the Microsoft 365 connector and limit its tools, as an Owner or Primary Owner can. If Priya's custom role has that setting, she can add the connector from **Organization settings > Connectors**.

This route is for Enterprise plans. On a Team plan, an Owner or Primary Owner adds the connector. It also covers only the Claude side: a Microsoft Entra Global Administrator still has to approve the connector before members can connect.